**`StartRawRecording()` and recording permission for Zoom share data**

`StartRawRecording()` is a method on the Zoom Meeting SDK's `IMeetingRecordingController` that a Windows app must call before subscribing to a screen share's raw data. The Zoom plugin guide in anthropics/knowledge-work-plugins lists it as one of two requirements. The other is recording permission, which the app has if it is host, is co-host, or has been granted recording permission.

```cpp
SDKError err = g_recordController->StartRawRecording();
if (err != SDKERR_SUCCESS) {
    std::cerr << "Failed to start raw recording: " << err << std::endl;
    return;
}
```